Requests that a Claude Tag Bundle Domain used to allow, and requests that it used to block, get their outcome from whatever else covers them after that Bundle Domain is gone. Someone planning a removal therefore has to consider what else covers those requests. The beta Claude API method that performs the removal and triggers this handover is Delete Bundle Domain.